The litigation-legal `/cold-start-interview` skill (anthropics/claude-for-legal) has Claude report every integration in one of three forms:

```
- ✓ [Integration] — connected (tested)
- ⚪ [Integration] — configured but not verified. Open your MCP settings to confirm.
- ✗ [Integration] — not found. [Feature] will fall back to [manual alternative]. [How to connect.]
```

A ✓ is allowed only after a simple MCP tool call, such as a list or search, returns a successful response, and never on configuration alone. A ⚪ with a one-line how-to is used when the connection can't be probed.